**Q: Federation handles my automated jobs, fine. But when I'm working interactively on the Claude Platform, don't I still end up with an API key in my hands?**

According to Anthropic, you don't have to. It pairs two mechanisms: Workload Identity Federation (WIF) for workloads, and this command for interactive sessions:

```
ant auth login
```

WIF covers the automated side, where a workload authenticates with an identity it already has and receives a short-lived, scoped credential at request time. The `ant auth login` command covers the case where a person is working in an interactive session. Anthropic's claim, made in its June 17, 2026 announcement, is that with the two together developers never have to handle a static API key when building with the Claude Platform.